Claude Managed Agents was adopted by Sentry partly because of pull from the software monitoring company's own customers. Many of them were already using Claude Code for both local and cloud-based development. They wanted an experience that bridged Sentry's debugging capabilities with Claude's coding strengths, which fit Sentry's plan to extend its Seer debugging agent from diagnosis to automated fixing.